Every attempt by Dmitri to change Claude's GitHub access ends in HTTP 403, and his script prints only the status number. He has been swapping API keys at random to see whether one gets through.

The response body holds more detail. Update Bundle Repositories, the beta Claude Tag API endpoint that replaces the repositories a Bundle grants Claude access to (`POST /v1/organizations/claude_tag/bundles/{bundle_id}/repositories`), reports its specific error codes in `error.details.error_code`. Five of them come with status 403:

- `api_key_scope_missing`
- `claude_tag_writes_not_enabled`
- `compliance_configuration_restricted`
- `organization_level_scoped_api_key_required`
- `remote_sessions_not_enabled`

Dmitri changes the script to print that field, which shows him which of these codes he is facing. He also keeps a fallback branch, because the endpoint, like any method, can return the general HTTP errors of the Claude API as well.